After redesigning the first-run experience of a budgeting app, designer Dong-hyun Idowu wants reactions from many users at once, and he especially wants to see where different groups split.

The listing for the august connector suggests prompts for exactly this group-level work. august builds digital twins, which it describes as models of a company's users trained on the company's data, and lets a team question them inside Claude. One suggested prompt is "Run a focus group on our new onboarding flow and show me where the segments disagree", where a segment is a group of users. Another is "Survey trial users on the one feature they went looking for and could not find". The first uses the connector's focus group format, and the second uses its survey format, which can go to whole segments. Dong-hyun can type either into Claude as written.